The tool names `mend-findings`, `mend-get-finding-details` and `mend-suppress` appear together in one Claude marketplace listing, alongside `mend-cli`, `search_docs`, `mend-get-projects-tree` and `mend-get-mcp-rules`. Two more tools in the same list have names ending in `-assistant`: `mend-dependencies-assistant` and `mend-code-security-assistant`. All nine belong to Mend AppSec MCP, which brings Mend.io's application security intelligence directly into Claude.